**My client config offers choices for code challenge method and response mode. How much freedom do I have with signing in with Claude?**

Very little, because the discovery document lists exactly one value for each of these settings:

| Field | Value |
| --- | --- |
| `response_types_supported` | `code` |
| `response_modes_supported` | `query` |
| `code_challenge_methods_supported` | `S256` |

Set the response type to `code`, the response mode to `query`, and the code challenge method to `S256`. If your client defaults to anything else for one of them, change it to the listed value. The same document sets `authorization_response_iss_parameter_supported` to `true`, in case your client has a matching option. Signing in with Claude is in beta, so parameters can change.